Forty municipal transit agencies use a route-planning assistant built on Claude. Some will supply their own storage and encryption key, and others haven't answered yet. The platform engineer wonders if setup can begin while replies trickle in.

The prerequisites for offering Enterprise Frontier Safeguards (EFS) on Claude Platform include having chosen a path, which turns on who holds the key and the bucket. That choice comes before the setup steps because two of them depend on it: step 3, connecting the bucket, and step 4, creating the workspace that has EFS on.

There is one shortcut. If every customer holds its own key and bucket, the platform leaves out steps 3 and 4 entirely. The condition is all customers, so agreement from most of the agencies doesn't qualify. The engineer collects the answers, settles the path and then starts.